**I've been running agents in production for a while, so I care mostly about engineering lessons. What do Zed and ClickHouse actually get into in their Claude Sonnet 5 session with Anthropic?**

In the on-demand webinar "Production-Grade Agents on Claude Sonnet 5: Live with Zed and ClickHouse", each team explains how it uses Claude Sonnet 5 for sustained, high-volume agent work. Anthropic's description lists the specific ground they cover: what Claude Sonnet 5 unlocked for them, the design decisions that made it hold up in production, and where it changed what they could ship. The session also promises honest reflections on what worked and what didn't, along with takeaways that Anthropic says viewers can apply immediately.